"One agent failing must not fail the run" is the system prompt instruction for failure handling in a Claude Managed Agents (beta) dynamic workflow run. Since the agent writes the workflow from its prompt, the line tells it to build a run that continues past a failed agent. A companion sentence says how to report the gap. For a contract reviewer, the pair is:

```text
One agent failing must not fail the run. List a contract whose agent failed as not covered.
```

Replace "contract" with the item type of the agent's domain.